**`claude_code_metrics.tool_actions`**

`claude_code_metrics.tool_actions` (type `AnalyticsToolActions`) gives per-tool accepted and rejected counts for the Claude Code file modification tools. It is part of each user row from `GET /v1/organizations/analytics/users`, available to Claude Enterprise organizations with a `read:analytics` key. Its four entries are `edit_tool`, `multi_edit_tool`, `notebook_edit_tool` and `write_tool`, and each holds an `accepted_count` and a `rejected_count` of tool proposals. The values below are examples.

```json
{
  "edit_tool": { "accepted_count": 12, "rejected_count": 2 },
  "multi_edit_tool": { "accepted_count": 3, "rejected_count": 0 },
  "notebook_edit_tool": { "accepted_count": 0, "rejected_count": 0 },
  "write_tool": { "accepted_count": 5, "rejected_count": 1 }
}
```